`indices.create` and `search` on the Elasticsearch Python client are called without a `body=` parameter in the Contextual BM25 code of the Claude Cookbook guide "Enhancing RAG with contextual retrieval" (September 13, 2024). Settings, mappings, query and size each go in as their own keyword argument. Creation is guarded by `indices.exists`, so an index that already exists is not created again.

```python
if not self.es_client.indices.exists(index=self.index_name):
    self.es_client.indices.create(
        index=self.index_name,
        settings=index_settings["settings"],
        mappings=index_settings["mappings"],
    )
```

Searching follows the same style, with `index=`, `query=` and `size=k` passed to `es_client.search`.